One Claude account that manages both the OAuth app and the connector listing is a requirement for signing in with Claude, the beta sign-in option for MCP connectors. The connector appears in the OAuth app's settings only for someone who is an Admin of the Claude Console organization and who also manages the listing on claude.ai. On a Team or Enterprise plan, the account to use is an Owner or Primary Owner.